It looks like a chicken-and-egg problem. A beekeeping-supplies shop is adding a hive-care assistant in a brand-new Claude workspace, and its AWS KMS key policy admits only listed workspaces. The developer can't list a workspace that doesn't exist yet, and an unlisted workspace can't use the key.

Claude Platform resolves this through ordering. The policy identifies a workspace by its compartment ID, which must be added before the key is attached. For a new workspace:

1. Create the workspace without the key.
2. Copy its **Compartment ID** from under **Encryption key** on the Claude Console's Data retention page, or read `compartment_id` from the Get Workspace endpoint.
3. Add that ID to the `kms:EncryptionContext:anthropic:compartment_uuid` list in the `AllowAnthropicCMEKCrypto` statement of the key policy.
4. Attach the key to the workspace.

This order applies to keys carrying the optional workspace condition. The policy from CMEK setup allows every workspace in the organization.